**Our change process favors reviewed scripts over console clicks. Does the Claude side of setting up a Cloud KMS key allow that? One of our teams reaches Claude through Google Cloud, if that matters.**

On Claude Platform, yes. Adding a customer-managed encryption key (CMEK) and attaching it to a workspace can be scripted through the Admin API, as an alternative to doing it manually in the Claude Console. Review the attach step with care, because attaching a key can't be undone.

If your other team uses Claude Models on Google Cloud (Anthropic managed), it adds and attaches its key by following the Claude Platform steps in the Claude Console. That team opens the console from Google Cloud and needs the `roles/claude.admin` IAM role instead of Organization Admin.